# Zero data retention: how it applies to traced products

Zero data retention still permits Full content, the Claude OpenTelemetry mode that exports prompts and responses. On Messages API requests, the Claude API holds the content being exported only in memory, and only until it delivers that content to the destination. Claude Managed Agents stands apart because it isn't eligible for zero data retention. Its data retention stays the same whether or not you use OpenTelemetry.